**Q: I figured connection monitoring in the Zoom Video SDK for Web was an optional extra, something to add later if users complain. Is that fair?**

No. The event-handling guide in the Zoom plugin, a partner-built Claude plugin in Anthropic's knowledge-work-plugins repository, marks the `connection-change` event as required. The event reports changes in the state of the connection to the session, and its payload carries two fields, `state` and `reason`. The guide's handler covers four values of `state`: `'Connected'`, `'Reconnecting'`, `'Closed'` and `'Fail'`. A handler begins by pulling both fields out of the payload and then branches on `state`:

```javascript
client.on('connection-change', (payload) => {
  const { state, reason } = payload;
  // state: 'Connected', 'Reconnecting', 'Closed' or 'Fail'
});
```